**Q: Setting to keep sandboxed commands in Claude Code away from credentials?**

That setting is `sandbox.credentials`, which Claude Code 2.1.187 added. It blocks sandboxed commands from reading two kinds of things: credential files and secret environment variables. Covering both means it addresses secrets stored on disk in credential files as well as secrets held in the environment. As the name suggests, it belongs to Claude Code's sandbox settings, and the block is described as applying to sandboxed commands. You need version 2.1.187 or later to use it.